A bike-rental marketplace needs Claude to operate a browser setup of its own making, and the engineer wants one complete model to study before connecting the pieces.

Anthropic's advanced example for the browser toolset (beta, Python and TypeScript SDKs) gathers the main parts of writing a driver into one class, `MyBrowser`, a subclass of `BetaAbstractBrowserToolset20260801`. It implements `navigate`, `screenshot` and `left_click`, plus `_browser_state` (`browserState` in TypeScript), the state report every driver needs.

```python
class MyBrowser(BetaAbstractBrowserToolset20260801):
    def __init__(self, backend, **options):
        super().__init__(**options)
        self.backend = backend
```

`backend` is yours to write: it stands for a wrapper around a library such as Playwright. The URL policy is only an example. The class runs with the tool runner and early start, which can begin a call while the response streams; Python enables it with `stream=True` and `run_tools_eagerly=True`. A call that has started can't be taken back.